Before projections begin, net income has to tie across the statements, which shows the numbers reconcile. Four other checks accompany it: 3-5 years of all three financial statements are in place, key metrics are correctly calculated, the Excel file has been saved and opens, and sources are recorded down to 10-K dates and page numbers. These five checks close the historical extraction work in Step 1 of Task 2 of the initiating-coverage skill in anthropics/financial-services.